**`first-mod`**

`first-mod` is the tutorial mod for Claude Code v2.1.287 or later, a plugin whose functions run on events. It counts the tool calls Claude makes, displays the count beside the spinner and adds a `/tally` command that prints it. It has three files:

```text
first-mod/
├── .claude-plugin/
│   └── plugin.json
└── hooks/
    ├── hooks.json
    └── register.js
```

`plugin.json` is the manifest, `hooks.json` points to the code file, and `register.js` is the code, called the hooks module.